**Same word twice, one caveat**

"Eligible" appears for both zero data retention and HIPAA, and `/v1/messages` is the endpoint to which the two statuses apply. They differ in one respect: for zero data retention, restrictions apply to Covered Models, while the HIPAA status is stated simply as "Eligible". The Claude Platform feature described by these entries is adaptive thinking, in which Claude itself settles how much reasoning a request gets, if any.